**Troubleshooting: two surprises when installing a Claude Code plugin**

A plugin marketplace is a catalog from which Claude Code installs plugins. Two errors can appear while you set up a plugin that someone else publishes, and they differ in how much they block.

*Symptom 1: nothing is installed.*

```text
Marketplace "acme-tools" is already added from a different source (github:acme/plugins). To use this source instead, remove that marketplace first with /plugin marketplace remove acme-tools.
```

This appears after you pass `--marketplace <source>` on the install command, either inside a session or from your shell. Claude Code fetched the catalog and found that its name matches a marketplace you added earlier from somewhere else. The earlier marketplace stays in place, and the plugin isn't installed. If the marketplace you already have is the right one, install from it by name with `/plugin install <plugin>@<name>`. If you want the new location, run `/plugin marketplace remove <name>` and retry the install.

*Symptom 2: the plugin loads with a piece missing.*

```text
commands path escapes plugin directory: ./../shared.md
```

One of the plugin's component paths leads outside the plugin directory, or Claude Code couldn't confirm that it is inside. Claude Code drops that one path and loads everything else. For a path declared in `plugin.json` or the marketplace entry, the first word names the declaring field, here `commands`. Output from `claude plugin` commands words it as `Path escapes plugin directory: ./../shared.md (commands)`.

If you only installed the plugin, send the message to its author. If you maintain it, move the referenced file into the plugin directory and point to it with a `./` relative path. Where the path, or a folder above it inside the plugin, is a symlink leading outside the plugin, put a copy of the target in its place.